**A usage chart that dips for no clear reason**

A developer at a biotech company on Claude Enterprise maintains a spend dashboard filtered to the `chat` and `cowork` products. The totals drop, although researchers say they use Claude Science plugins as much as before.

Product attribution has changed. For Claude Enterprise organizations, some Claude Science plugin use now counts under the `science` product instead of `chat`, `cowork`, or `chat_cowork_unified`. This applies to the Usage and Cost Analytics API and to the usage and cost reports of the Claude Enterprise Analytics API.

The fix is to add `science` to any product filter that lists one of those three values. Two details affect how the chart reads afterward. Earlier usage doesn't move, so it stays under its original product. The `science` product also covers the Claude Science app, so adding it brings that app's usage into the filtered totals.